**We generate a `nonce` at the start of Sign in with Claude, but a search shows nothing ever reads it back. Does the JWT library handle that?**

Don't rely on it; compare `nonce` in your own code. The ID token's `nonce` claim has to equal the value that you stored when this sign-in began.

It's one of four claim checks that this beta flow requires after the signature verifies. `aud` must be your app's client ID, `iss` must be `https://identity.anthropic.com/users`, and `exp` must still be in the future. Reject the token if any of the four fails.

Review your library call too. Most libraries cover the signature and `exp`, but many check `iss` and `aud` only when you supply the expected values, so supply both.